**I've got a helper that builds `MessageCreateParams` for our normal Claude calls in Java. I'd like to reuse its output for each batch entry. Doable?**

Not directly. In the Java SDK, a Message Batches API entry is built with `BatchCreateParams.Request.builder()`, and its `params(...)` method takes only a `BatchCreateParams.Request.Params`. A `MessageCreateParams` isn't accepted. Porting the helper is mostly a change of type, since the `Request.Params` builder has the same methods: `.model()`, `.maxTokens()`, `.addUserMessage()` and `.addTool()`.

```java
BatchCreateParams.Request.Params params = BatchCreateParams.Request.Params.builder()
    .model("claude-opus-5-6")
    .maxTokens(16000L)
    .addUserMessage("Write a tagline for a bike shop")
    .build();
```

While porting, remember that batch requests can't set `stream`, `speed`, `fallbacks` or `max_tokens: 0`, and can't use async tools (the wait tool, or `status` on a `tool_result`).